The same Admin API key can show up under two actor types in the Claude Compliance API Activity Feed, depending on its use. Managing users, invites, workspaces or API keys is recorded as `admin_api_key_actor`, identified by `admin_api_key_id`. Calling the Compliance API is recorded as `api_actor`, identified by `api_key_id`, just as it is with a Compliance Access Key. Claude API requests made with a customer-issued key also fall under `api_actor`. Each of the two types includes `ip_address` and `user_agent`.